**Telling apart 400 responses when listing Claude models**

A status of 400 from the beta Claude API's `GET /v1/models` call (List Models) does not identify the cause by itself, since both of the endpoint's specific errors share that status. To distinguish them, a client inspects the response body at `error.details.error_code`. The value found there can be `organization_on_hold` or `claude_code_key_creator_not_member`. Error handling should also cover the general HTTP errors, which any method can return in addition to these two codes.